Some Google Cloud organizations permit IAM grants to their own members and to nobody else, using a domain-restricted sharing policy. That restriction gets in the way when you link a project in the Verification Portal for Claude Platform, because the project must grant a role to Anthropic's verifier service account. Allow up to 15 minutes for an edit to the policy to apply. The failing command reports either “not in permitted organization” or “do not belong to a permitted customer”.